"Cost is something you engineer," said Emre Yamangil, arguing that the difficulty in legal AI lies less in one correct case than in a correct hundred-thousandth case at a price a firm can afford. The practice behind that remark is per-task cost tracking, which lets a jump in spending be traced to its cause within a day. Yamangil is Principal Machine Learning Engineer at EvenUp, whose personal injury platform runs on Claude.